Nursing a sore wrist, Samuel wants to nudge several background Claude Code tasks with a sentence each and occasionally check a repository's state, with as little typing and window switching as possible.

He can do all of it from the peek panel in agent view, the research-preview screen that `claude agents` opens. Pressing `Space` on a selected row opens the panel. He types a reply and presses `Enter` to send it to that session. Prefixing the reply with `!` sends a Bash command instead:

```text
!git status
```

To avoid typing, he can use voice dictation, provided it is enabled in hold mode. Holding his push-to-talk key while the reply input is focused dictates the reply. Dictation works the same way in the dispatch input at the bottom of agent view, where new tasks are described.